A budget for keeping workspace data in your own bucket needs lines for storage, reads, writes, key operations, and network transfer where applicable. All of those charges come from your cloud provider. No line is needed for a fee from Anthropic for the feature itself, because Anthropic does not charge for customer-owned storage in Enterprise Frontier Safeguards (EFS), which is a beta offering.